**Explicit `cache_control` markers for multiple stability boundaries**

Explicit `cache_control` markers let a Claude API request hold several cache breakpoints, each on a block the developer picks. They are needed when parts of a prompt change at different rates: tools never, context daily, conversation on every turn. A stability boundary is the point where a more stable part gives way to a more volatile one. Automatic caching places exactly one breakpoint, so it cannot cover several boundaries. Here tools, which render before `system`, are cached by the first marker.

```json
"system": [
  {"type": "text", "text": "<fixed instructions>", "cache_control": {"type": "ephemeral"}},
  {"type": "text", "text": "<daily context>", "cache_control": {"type": "ephemeral"}}
]
```